**Q: Am I right that the Claude for Financial Advisors rebalance memo covers more reasons to trade than allocation drift?**

Yes. The Trigger for Action part of the Rebalance Rationale Memo template, in Anthropic's Claude for Financial Advisors plugin, offers five checkboxes, and drift is only the first:

```
- [ ] Allocation drift beyond IPS bands
- [ ] Cash to deploy / withdrawal to fund
- [ ] Tax-loss harvesting opportunity
- [ ] Model change / strategy update
- [ ] Client-directed request
```

IPS stands for investment policy statement. Below the checkboxes is a Details line. It records what drifted, by how much, and why, with market movement and flows given as example causes.